A newsroom tool summarizes wire stories with the Claude API. To save money, the developer moved summaries into batches and added a step that reruns failed ones with more effort. The cost dashboard looks good, but editors say that summaries now arrive too late to use.

The dashboard showed only half of the effect. Several Claude API cost levers add latency. Batch processing adds it above all, and re-running failures at higher effort adds it too. Batching is a free win in terms of output quality, yet that does not make it free in time.

When both cost and speed matter, seconds should be tracked beside dollars. The developer adds a time-per-summary column next to cost-per-summary and records both for each lever. With both numbers visible, the newsroom can decide which stories can wait for a batch and which cannot.